**Design note: connecting a repository's tools to the Claude Code interface**

Our team has a file index and an issue tracker, and Claude Code offers a setting for each. One affects what goes into the prompt, and the other acts on what comes out of a turn.

**Input side.** The `fileSuggestion` setting runs a command to supply `@` path autocomplete. Our script stays thin: it pulls the `query` field from the JSON on stdin with `jq` and hands it to the index. Here `your-repo-file-index` stands for our own search command.

```bash
#!/bin/bash
query=$(cat | jq -r '.query')
your-repo-file-index --query "$query" | head -20
```

Although `head -20` passes up to 20 lines, Claude Code shows at most 15 paths. Under the status line and file suggestion gates, it turns the command off or runs only a managed value, skipping ours without warning.

**Output side.** The `footerLinksRegexes` setting needs no script. Claude Code matches a regex against turn output, meaning Claude's responses and tool results such as file contents and fetched pages, and renders a clickable badge in the footer below the input box for a match. It is meant for IDs that project CLIs print, such as those from review tools and issue trackers.

```json
{
  "footerLinksRegexes": [
    {
      "type": "regex",
      "pattern": "\\b(?<key>PROJ-\\d+)\\b",
      "url": "https://issues.example.com/browse/{key}",
      "label": "{key}"
    }
  ]
}
```

When `PROJ-1234` occurs in a tool result or a reply, this entry produces a `PROJ-1234` badge that opens `https://issues.example.com/browse/PROJ-1234`.

**Placement.** `fileSuggestion` can live in any settings file, including the project's `.claude/settings.json`. `footerLinksRegexes` is scoped to user or managed settings, so it goes in each developer's `~/.claude/settings.json` or in the settings the organization deploys.